**`Expiration` in `awsCredentialExport` output**

`Expiration` is an optional field in the JSON printed by an `awsCredentialExport` command, the Claude Code setting that supplies AWS credentials for Amazon Bedrock. The field determines how long Claude Code caches those credentials. Given a valid ISO 8601 timestamp such as `2026-01-01T00:00:00Z`, Claude Code keeps the credentials until five minutes before that time. When the field is absent, the credentials are cached for one hour.